**What a response holds under `thinking.display` `"updates"`**

`thinking.display` gained a third value, `"updates"`, in beta on September 1, 2026, enabled by the `thinking-display-updates-2026-08-18` header. Under this value, reasoning returns with an empty `thinking` field, matching the `"omitted"` value. The difference lies in progress updates, the short notes written between tool calls, which come back as text. Claude Fable 5.1, Claude Mythos 5.1, and Claude Fable 5 write such notes. A response has at most one `thinking` block before a tool call.